Every Monday, an IT administrator at a hotel group compares an HR spreadsheet with the member list of its Claude Enterprise organization, adding starters and deleting leavers. She wants accounts ready before anyone's first login.

SCIM directory sync replaces that routine. It provisions and deprovisions users in Claude or Claude Console based on their assignments in the Identity Provider (IdP), and users do not have to log in first. Someone removed from the Anthropic IdP app is removed automatically. SCIM is available for Enterprise plans and for Console organizations with their own parent organization or an Enterprise one, but not for Team plans.

Two details matter when SCIM runs without group mappings. Users assigned to the IdP app are provisioned to all organizations joined to the parent organization, and roles and seat types still have to be changed manually.